The Phase 4 (Impact Assessment) checkpoint in the complete workflow of the scientific-problem-selection skill, from Anthropic's Bio-Research plugin, tests the scores produced in that phase. The user has selected an optimization function for the project and scored it on both axes. The checkpoint asks, "Do you score MEDIUM-HIGH on at least one axis?" A project that falls short goes back to Skill 1, where the user looks for a higher-impact angle.